A maintenance software team wants to pull machines, parts and technicians out of thousands of repair reports. Their developer notices that every request resends the same instructions and the same schema, and that only the report itself differs.

Two choices from the Claude Cookbook guide "Knowledge graph construction with Claude" keep the bill down. The first is the model: the guide extracts with Haiku (`claude-haiku-5-5`), which handles high-volume, schema-constrained work and is cheap enough to run on large corpora. The second is prompt caching, which cuts costs further when the extraction schema and instructions stay fixed from one document to the next. The developer caches the system prompt and the schema, and pays full price only for the text of each repair report.